# Decision guide: which Claude Code switch do you need?

Releases 2.1.186 to 2.1.195 of Claude Code, Anthropic's terminal coding agent, introduced several behaviors that come with a control. Find your situation below.

**You want shell output from `!` commands added as context without a reply.** Since 2.1.186, Claude responds automatically to the output of `!` bash commands. Restore the context-only behavior in settings.json:

```json
{
  "respondToBashCommands": false
}
```

**You log user prompts through OpenTelemetry and want to keep it that way.** The `claude_code.assistant_response` log event, added in 2.1.193, holds the model's response text. It is redacted unless `OTEL_LOG_ASSISTANT_RESPONSES=1`, but an unset variable follows `OTEL_LOG_USER_PROMPTS`. If you already log prompt content, response content starts arriving when you upgrade. Set `OTEL_LOG_ASSISTANT_RESPONSES=0` to stay prompts-only.

**You do not want idle background shell commands reaped.** Version 2.1.193 added automatic memory-pressure reaping for them. Turn it off with `CLAUDE_CODE_DISABLE_BG_SHELL_PRESSURE_REAP=1`.

**You want to scroll in fullscreen mode but not click.** Select menus such as permission prompts, `/model` and `/config` became clickable in fullscreen mode in 2.1.187. From 2.1.195, `CLAUDE_CODE_DISABLE_MOUSE_CLICKS` disables click, drag and hover while wheel scroll remains.

**You run unattended sessions and want more retries.** Version 2.1.186 capped `CLAUDE_CODE_MAX_RETRIES` at 15 and advised using `CLAUDE_CODE_RETRY_WATCHDOG` instead for unattended sessions. In 2.1.199, `CLAUDE_CODE_RETRY_WATCHDOG` began raising the default retry count for non-capacity transient errors to 300 and lifting that cap of 15.